# Questions and answers: `SdkMcpTool` and runtime types in the Python Agent SDK

**What is `SdkMcpTool`?**
It is the Python Agent SDK's definition for an SDK MCP tool created with the `@tool` decorator:

```python
@dataclass
class SdkMcpTool(Generic[T]):
    name: str
    description: str
    input_schema: type[T] | dict[str, Any]
    handler: Callable[[T], Awaitable[dict[str, Any]]]
    annotations: ToolAnnotations | None = None
```

**What does each field do?**
The `name` uniquely identifies the tool, and the `description` is text for humans. The `input_schema` validates input, and the `handler` is the async function that carries out the tool's work.

**Are annotations required?**
No. The `annotations` field defaults to `None`. When supplied, it holds a `ToolAnnotations` value with entries such as `readOnlyHint`, `destructiveHint`, `openWorldHint` and `maxResultSizeChars`.

**How do I read a tool's name?**
Use attribute access, as in `my_tool.name`. The `@dataclass` decorator means that an `SdkMcpTool` is an object instance at runtime, like `ResultMessage` (`msg.result`), `AgentDefinition` and `TextBlock`.

**Does that hold for every SDK type?**
It does not. Types defined with `TypedDict`, including `McpStdioServerConfig`, `ThinkingConfigEnabled` and `SyncHookJSONOutput`, are ordinary dicts once the program runs. They need keys, so `config["budget_tokens"]` works and `config.budget_tokens` does not.

**Can I tell the two kinds apart from how a value is built?**
The constructor call gives no clue, because `ClassName(field=value)` is accepted for dataclasses and `TypedDict` classes alike. The results differ: a dataclass call yields an object with attributes, and a `TypedDict` call yields a dict. Check whether the class is declared with `@dataclass` or `TypedDict` before choosing dot or bracket access.